Moving graphics give Noor headaches. She is a financial analyst who uses Claude Code to tidy her Python scripts, and while Claude works she has taken to covering the bottom of the window with another app so she won't see the spinner and the shimmering text.

One setting replaces that workaround. With `prefersReducedMotion` set to `true`, Claude Code shows reduced or no spinners, shimmer and other animations:

```json
{
  "prefersReducedMotion": true
}
```

This option is a setting, not a command-line flag or an environment variable, so Noor adds it to her Claude Code settings. She doesn't need screen reader mode, which replaces the whole visual terminal interface with plain, linear text for tools such as VoiceOver and NVDA. Reduced motion is the option meant for people with her need.